# Troubleshooting: No Tools Run in a Managed Agents Sandbox on Amazon Bedrock

**Symptom.** A Managed Agents session on Amazon Bedrock (beta API) brings S3 data into its sandbox through mounts or copies, and no tool is executing there.

**First check.** List the session's error events and read `error.type`, `error.message` and `error.path` on each one:

```http
GET /anthropic/v1/sessions/{session_id}/events?types[]=session.error
```

Each of the three errors below blocks tool execution in the sandbox until the sandbox starts successfully.

**`s3_access_denied_error`.** There are two possible causes. Either S3 turned away the sandbox's execution role, or the bucket is not owned by the account that created the session. The `path` field gives the `mount_path` of the entry that failed, and it is null when that entry could not be identified.

**`s3_not_found_error`.** Something the session points at is missing: the bucket, in the case of a mount, or the object, in the case of a copy.

**`s3_copy_error`.** A copy failed and no narrower error type fits the cause. One known cause is an object that exceeds the `s3_object` size limits.

**Recovering from `s3_access_denied_error`.** The `retry_status` field, which tells the client what to do next, is always `exhausted` for this error.

1. Fix the cause, such as the role's access or the choice of bucket.
2. Send a new message. Doing so makes the session attempt the mounts and copies again.
3. Do not resend earlier messages that the session accepted, because the session keeps them.

**Why no idle event arrived.** An `s3_access_denied_error` can end a running turn with the stop reason `retries_exhausted`. When the session was already idle, it holds on to its existing stop reason and emits no `session.status_idle` event, so a client waiting for that event after the error may not get one.